**Every call I make to Claude repeats the same huge system prompt. How do I mark it for caching from PHP?**

Prompt caching is the Claude API feature for this. In the Anthropic PHP SDK, pass `system:` as an array of text blocks and put `cacheControl` on the last block of that array. Plain array shapes with camelCase keys are the idiomatic style:

```php
$message = $client->messages->create(
    model: 'claude-opus-5-6',
    maxTokens: 16000,
    system: [
        ['type' => 'text', 'text' => $longSystemPrompt, 'cacheControl' => ['type' => 'ephemeral']],
    ],
    messages: [['role' => 'user', 'content' => 'Summarize the key points']],
);
```

With several system blocks, the final one carries the marker.